Why would a Claude Managed Agents session connect to an MCP server with no token at all? This is the runtime fallback when the lookup for a credential finds nothing. The platform tries the connection unauthenticated, and the result is an error if the server demands authentication. To rule this cause out, check that a vault (a per-user credential collection) passed in the session's `vault_ids` contains an MCP credential whose `mcp_server_url` matches the server's URL. Vaults and Managed Agents are beta features.